Reps who had never used an agentic AI tool and AI engineers with deep expertise both work at Cyera, where all employees have Claude access. Letting the AI-fluent group run while bringing the others along is "super hard," and it was expected to remain among the company's biggest challenges over the next few months. That expectation was voiced by Steve Klementowski, VP of AI, who said the engineers "know ten times more than I can ever hope to know."